Tomás was about to write three scripts: one to push Claude events into the company's SIEM (its security event monitoring system), one for the data lake and one for long-term archiving. Each would be his to maintain.

Brava Security removes the need for those scripts. It ingests the Claude activity feed via the Claude Compliance API and routes it into an organization's existing SIEM, data lake and archive, where it is searchable for investigation. One feed then powers monitoring, insider risk, retention and governance with no custom collectors. On Claude Enterprise, that feed covers user logins, admin actions and configuration changes.

The Compliance API is offered to Claude Enterprise plans and Claude Platform customers. As an Enterprise customer, Tomás has the Primary Owner enable it, obtains an access key, and connects using the Brava Security setup guide.